**How to report what a whole-repository Claude Security scan covered**

These steps follow the report spec of the Claude Security plugin for Claude Code. They apply when writing CLAUDE-SECURITY-RESULTS.md after a scan of an entire repository. The inventory is the step that partitions the repository into components.

1. Read `revision.dirty` in the run directory's scan-meta.json before writing the opening paragraph. If it is `true`, say that the working tree held uncommitted changes or untracked files, and never name or explain them, because which ones is not recorded. If it is `null`, say that the tree state could not be determined. For any other value, leave the subject out.

2. In the Coverage section, name every area left out on purpose. Each entry of coverage.skippedComponents gives the paths and a one-line reason such as vendored, generated or documentation. A directory skipped on purpose counts as disclosure, not failure.

3. Report coverage.completenessCheckOutcome. The workflow requires the inventory to account for every top-level directory as scanned or explicitly skipped. "checked" means the whole tree is accounted for. "partial" means some directories were neither scanned nor skipped, and each one in coverage.unaccountedTopLevelDirs must be listed. "not-checkable" means completeness could not be checked, which the report says plainly. "not-applicable" covers a diff, commit or scoped scan, or a low-effort run with no inventory.

4. Check coverage.inventoryFallback. When it is set, the inventory's partition went unused and the whole tree was read as one component, a result that is complete but coarser. Give the recorded reason: "incomplete-partition", "inventory-failed" or "empty-partition".

The spec's rationale for the Coverage section is that a reader who knows what was not looked at can calibrate everything else.